After 3.5 hours without activity, an automatically armed watch on an artifact comes to an end in Claude Code. The time limit covers only watches that were set up automatically, not those a user requested. Publishing the artifact once more or watching it once more puts the watch back in place. This change to artifact watching arrived in Claude Code 2.1.283.